For the next few days Daniel wants one of his Claude Code plugins to stay quiet in a particular repository, but he doesn't want to throw away the settings he typed into its file. The plugin-settings reference in the plugin-dev toolkit recommends an `enabled` field for explicit control. It goes in the frontmatter, the YAML block at the top of the `.claude/plugin-name.local.md` file:

```yaml
enabled: true
```

The benefit the reference names is that the plugin can be deactivated temporarily without deleting the file. The multi-agent-swarm hook shows how a script honors the field: it exits with status 0 whenever the value is anything other than `true`.

```bash
if [[ "$ENABLED" != "true" ]]; then
  exit 0
fi
```

Daniel changes one line now and restores it later, and the rest of his configuration stays in place.